Two university students have a free Saturday, little money and no car. Plenty is happening in their city, and their problem is narrowing a long list down to something cheap and close by.

The Claude marketplace has a plugin for live entertainment called Fever Event Discovery, which finds events through Fever. Its listing states that events can be filtered by popularity, price, rating, or proximity. Price addresses the students' budget, and proximity, meaning how near an event is, addresses the lack of a car.

The other two filters answer different questions. If the students cared most about how well an event is rated, rating would be the relevant filter, and if they wanted a popular event, they would filter by popularity. They can start using the plugin by selecting "Add to Claude" on the Fever Event Discovery listing.